**Q: I've led engineering teams for years, so I assume the Brex engineering lead who praised Claude Code was mostly talking about hours saved. Correct?**

No. Hércules Gimenes, Software Engineering Lead on Brex's Product AI team, told Anthropic for an October 2025 article that time savings were not his gain from Claude Code, Anthropic's agentic coding solution. "I don't think I save time using Claude Code," he said. "I refine the problem itself much more." His explanation was that he can try three approaches to the same problem in the same amount of time. After the third approach, Gimenes said, "you have a much clearer understanding and a much cleaner interface."